AI Producer by OpusClip, a video-editing connector in the Claude marketplace, lists tools for projects, workspaces and tasks. The project tools are `list_projects`, `get_project`, `list_project_assets`, `get_project_asset`, `list_versions` and `finish_project`. For the workspace it has `list_workspace`, `get_workspace_file` and `commit_workspace`, and for tasks it has `get_task` and `cancel_task`. The connector also lists `get_view_url`, `get_export_url`, `get_pricing` and `get_chat_history`.